A customer support trainer is preparing a short guide for colleagues and wants the exact names of the operations that the InfiniteWatch connector exposes in Claude, so the guide matches what people will see.

InfiniteWatch MCP, the connector listed in the Claude marketplace, provides eight tools:

- `analyze_trend`
- `ask_how_to`
- `ask_infinitewatch`
- `compare_channels`
- `diagnose_issue`
- `get_examples`
- `get_insights`
- `summarize_interaction`

The trainer can also note two limits that apply to all eight. Every tool call is scoped to the user's selected InfiniteWatch organization, and the connector is read-only, so none of these tools creates, modifies or deletes customer interaction data. Colleagues work with the connector by asking natural-language questions inside Claude.